To keep the monitoring bill down during a weekend migration, a developer at a used-textbook exchange wants to pause trace export from its Claude-powered listing helper. She assumes that the weekend's traces will queue up and flow in on Monday.

They won't. The export runs through an OpenTelemetry destination, which names the OTLP endpoint that receives spans from the Claude API. While a destination is disabled, the API drops the spans meant for it, and enabling it again doesn't backfill them. The weekend stays a permanent gap in that tool.

If she accepts the gap, she clicks **Enable** on the destination's page in the Claude Console on Monday, and export starts again within about a minute. If she needs the weekend's data somewhere, she can keep another enabled destination covering the same workspace, because the API sends spans to every enabled destination that covers it.